**Three short recipes for the Anthropic Go SDK**

Each recipe assumes a `client` created with `anthropic.NewClient()` from `github.com/anthropics/anthropic-sdk-go/v2`.

**Recipe 1: turn a string into an uploaded file.** Since upload parameters accept any `io.Reader`, in-memory content works as well as a file on disk.

```go
fileMetadata, err := client.Files.Upload(context.TODO(), anthropic.FileUploadParams{
	File: anthropic.File(strings.NewReader("my file contents"), "custom-name.json", "application/json"),
})
if err != nil {
	panic(err)
}
fmt.Println(fileMetadata.ID)
```

The arguments of `anthropic.File()` run reader, file name, content type. Skipping the helper makes the multipart file name empty for a reader lacking `Filename()` or `Name()`, and makes the type `application/octet-stream` for a reader lacking `ContentType()`.

**Recipe 2: print every message batch ID.** The iterator pulls in additional pages by itself, and `iter.Err()` reports any error once the loop stops.

```go
iter := client.Messages.Batches.ListAutoPaging(context.TODO(), anthropic.MessageBatchListParams{
	Limit: anthropic.Int(20),
})
for iter.Next() {
	fmt.Println(iter.Current().ID)
}
if err := iter.Err(); err != nil {
	panic(err.Error())
}
```

**Recipe 3: give a Messages call a total budget and a per-try budget.** With `params` holding your `anthropic.MessageNewParams`:

```go
ctx, cancel := context.WithTimeout(context.Background(), 5*time.Minute)
defer cancel()
message, err := client.Messages.New(ctx, params, option.WithRequestTimeout(20*time.Second))
```

The option restricts every attempt, whether the first or a retry, to 20 seconds. The context sets 5 minutes for everything together, and a retry does not reset it.